**Is Enterprise Frontier Safeguards limited to Anthropic's own platform?**

*We use Claude through Google Cloud, and I had EFS filed away as first-party only.*

It was broader than that from the start. The November 23, 2026 beta of Enterprise Frontier Safeguards (EFS), which is Zero Data Retention for eligible organizations using Claude's most capable models, covered three platforms: Claude Platform, Claude Platform on AWS, and Claude Models on Google Cloud (Anthropic managed).

Google Cloud users got a related tool the next day. On November 24, 2026, Anthropic added the data controls API, also in beta. It sets the Cloud Storage buckets and Cloud KMS keys that EFS uses for your project on Google Cloud's Agent Platform. Plan for an approval step, since setting either a key or a bucket needs Anthropic's approval.